Every Monday, Claude posts a fundraising summary in a nonprofit's Slack channel. The campaign has ended, and Hamid can't decide whether to get rid of the task or shelve it until next spring.

In Claude Tag, the product that runs Claude in Slack, this is a routine: a scheduled or run-once task with its instructions and run history. There are two ways to delete one. An Owner can delete a channel's routine from the **Scheduled work** tab, or someone can ask Claude to delete it in the channel or direct message where it was set up. Both delete the routine and the sessions it ran, and Claude keeps responding.

To reuse the summary next year, Hamid should avoid deleting it. Pausing the routine there, or disabling it from the channel, keeps it on record.